**Migrating to Claude 4.6. Our format control was all prefilled `Assistant` turns. What replaces it?**

You have two options. Prefilling, meaning writing the start of the `Assistant` turn yourself, is unsupported on Claude 4.6 and later models and on Claude Mythos Preview, so on those models use one of these:

- **Structured outputs**, on models that support the feature. This is the recommended route on Claude Platform for JSON that follows a schema.
- **System prompt instructions** that state the format you want.

If your prefill opened a JSON object and you can express the object as a schema, confirm that your model supports structured outputs and use that. If you need more flexibility than a schema allows, define the format precisely in the system prompt with JSON, XML or a custom template.